Workspaces on Claude Platform are limited by default to 1,000 per organization. The figure matters for multitenant products on the Skills API, where each tenant gets its own workspace so that its custom Skills (uploaded Agent Skills) stay isolated. An organization that needs more workspaces than the default for tenant isolation should contact its account team.